Aiven's plugin listing in the Claude marketplace makes two statements about getting started: a free tier is available, and services are up and running in minutes. Its exact wording is "Free tier available, up and running in minutes." Both points are the listing's own claims. They accompany its description of a plugin for deploying managed PostgreSQL, Kafka, OpenSearch, ClickHouse and other databases, streaming and apps.